While reviewing a colleague's edit before rollout, Helen at a publishing house notices a bare ampersand in front of the new parameter, typed the way it would appear in a browser's address bar. The edit was meant to make the Claude email add-in use the company's own Microsoft Entra application.

The Claude for Outlook manifest is an XML file, and an XML file cannot contain `&` on its own. The separator has to be typed exactly as `&amp;`. A correctly edited line looks like this:

```xml
<bt:Url id="Taskpane.Url" DefaultValue="https://pivot.claude.ai/?m=outlook-1.0.0.5&amp;graph_client_id=YOUR_CLIENT_ID"/>
```

`YOUR_CLIENT_ID` is the client ID from the Entra app's Overview page. The version number in Helen's file can differ from `1.0.0.5`. She applies the same ending, inside the quotation marks, to every URL that starts with `https://pivot.claude.ai/?m=`, and leaves `resid` lines and the icon and support URLs alone.